**Quick history check: Claude 1 was deprecated in November 2024, right?**

Not quite, because two separate events are easy to merge. Anthropic announced the deprecation of the Claude 1 models on September 4, 2024. The November date you are remembering is the retirement: on November 6, 2024, Anthropic retired the Claude 1 and Instant models. The deprecation announcement therefore came about two months before the retirement. If you are recording the history of the Claude API, list September 4, 2024 as the day the Claude 1 deprecation was announced and November 6, 2024 as the day those models were retired.